**I administer tools for a large company. What controls and logging do we get if we roll out Claude Cowork?**

For Teams and Enterprise use of Claude Cowork, Anthropic lists three admin controls: you can set access by team, manage spend limits, and control tool permissions by department. On the monitoring side, Cowork activity streams to your organization's SIEM (the security information and event management system that collects logs) through OpenTelemetry. These controls matter because Cowork takes real actions on files and in connected tools, and Anthropic says Enterprise admins can configure permissions to customize security according to their needs.